**Vault credential response, Claude API: how do I tell what kind of credential it is?**

Read `auth.type`. In the Managed Agents beta, the `auth` field of a returned vault credential has one of three shapes, and its `type` value identifies which one you have:

- `"mcp_oauth"`: OAuth credential details for an MCP server.
- `"static_bearer"`: static bearer token details for an MCP server.
- `"environment_variable"`: details of an environment variable credential.

The top-level `type` doesn't help here, because it is `"vault_credential"` for all three kinds. Branch on `auth.type` before reading other fields, since the shapes differ: the two MCP kinds carry `mcp_server_url`, while the environment variable kind carries `secret_name`, `networking` and `injection_location`.